Healthy merges say nothing certain about webhook delivery when the two travel on different paths. A stand-in measurement, called a proxy signal, confirms only the path it actually observes. That point is illustrated by a made-up code-host incident in which the responder gave the all-clear based on merge health, although webhook delivery was the real symptom, and the problem later returned while merges had been fine the whole time. Anthropic's oncall-kit repository records this as the lesson of INC-2044, a fictional test-fixture incident dated 2026-05-20.